**Spending caps that did not lower the average bill**

After one runaway job, a logistics company put dollar ceilings on its route-planning agents, which run on Claude Managed Agents. A month later the average cost per plan is unchanged, and finance asks why.

The ceilings are backstops. A Managed Agents session budget is a hard dollar stop, with its amount given in cents, so "500" is $5. A workspace spend limit is the final backstop on the whole workspace. Both cap the damage, but neither saves per-task money.

The budget control that does save money on the Claude API is the task budget, which the model sees and paces itself against. It is advisory, in beta, has a streaming requirement and is not available on every current model.

The company should keep its caps as protection and pursue savings elsewhere: free wins such as prompt caching first, then tradeoffs such as lower effort or task budgets where supported.